# Worked example: one edited question, three follow-up requests

This example follows a Claude Cookbook run on Claude Sonnet 5.5 with the Python SDK, using `client.beta.messages.create` and `betas=["thinking-binding-controls-2026-08-01"]`. A user asked whether to leave extra time for a bike ride across Berlin. Claude's first `response` held one thinking block and one request for a `weather` tool, which reported fog. Below, `tool_result_turn` is the user turn carrying that report.

On this model a thinking block is bound to the conversation prefix that preceded it, so the example edits that prefix:

```python
edited_history = [
    {"role": "user", "content": question + " Thanks!"},
    {"role": "assistant", "content": response.content},
    tool_result_turn,
]
```

**Request 1, with `prefix_mismatch_behavior` at `"error"`.** The Claude API returned a 400:

```
messages.1.content.0: Invalid `signature` in `thinking` block. The block is bound to a different conversation. Remove the block, or set `thinking.block_binding.prefix_mismatch_behavior` to "drop_block". Content before this block differs from when it was created, first at `messages.0.content.0`.
```

The text gives two remedies and locates the first difference, here the edited question. A 400 is also the default for accounts created on or after August 31, 2026, while older accounts opt in with the beta header.

**Request 2, with `"drop_block"`.** The same history was accepted. The API discarded the stale block, so Claude went on without that reasoning, and the response said so:

```python
dropped.to_dict().get("input_transformations")
# [{'type': 'thinking_dropped', 'path': 'messages.1.content.0',
#   'reason': 'prefix_binding_mismatch'}]
```

Here `dropped` is the response to request 2, and `path` identifies the removed block.

**Request 3, with nothing edited.** The first message was restored to plain `question`, followed by the complete `response.content` and then `tool_result_turn`. This is the correct replay. It succeeded under `"error"` with `stop_reason=end_turn`, and Claude advised leaving about 10–15 extra minutes.